The `recruiting-pipeline` skill in Anthropic's HR plugin (repository anthropics/knowledge-work-plugins) includes a list headed "Metrics to Track" with five entries. In the order given, they are pipeline velocity, conversion rates, source effectiveness, offer acceptance rate and time to fill. The list sits alongside the skill's six pipeline stages, which run from Sourced to Accepted, and each metric carries a one-line definition.